An ML engineer wants to try a different model for answering questions from the wiki while leaving the rest of the pipeline alone. The knowledge-wiki quickstart in anthropics/claude-quickstarts handles this with environment variables. `COOKBOOK_MODEL` sets the model for every stage. Five other variables override one stage each: `COOKBOOK_BUILD_MODEL` covers the extractors and resolver, `COOKBOOK_CONSOLIDATE_MODEL` the analyzers and organizer, `COOKBOOK_QUERY_MODEL` the analysts, `COOKBOOK_LEAD_MODEL` the lead agent, and `COOKBOOK_BASELINE_MODEL` the baseline in the notebook's "What it costs" section. The analysts run on `claude-haiku-5-5` by default, so to move only them to Claude Sonnet 5.5 he sets one variable:

```bash
export COOKBOOK_QUERY_MODEL=claude-sonnet-5-5
```

Setting `COOKBOOK_MODEL` instead would change all the stages at once.